**Q: If my user settings and our managed settings both define `sandbox.credentials.files`, does one list override the other? And is there special path syntax?**

Neither list replaces the other. Claude Code combines the `sandbox.credentials.files` arrays from all the settings scopes that the session loads, so entries protecting credential files from sandboxed commands accumulate. A `deny` entry for `~/.pgpass` in your user file and another entry in managed settings both end up in the merged list. The exception is `mask` entries in project `.claude/settings.json` or local `.claude/settings.local.json`, which Claude Code drops.

For syntax, there is nothing new to learn: the `path` values accept the same prefixes that the `sandbox.filesystem.*` settings use.